Handling a `tool_use` block, the part of a Claude API response in which Claude asks for a user-defined tool to be run, is a three-step job for the application:

1. Run the tool with the input that Claude provided.
2. Return the tool's output in a `tool_result` message.
3. Continue the conversation.